During the day, a dispatcher signs off on route changes proposed by a courier company's agent. Overnight nobody is at the desk, and the developer wonders what the app should answer then.

Claude Managed Agents leaves that choice to client code through the tool-confirmation round-trip. The client watches the stream for tool-use events marked `evaluated_permission === 'ask'` and answers each with `user.tool_confirmation`. In TypeScript:

```ts
for await (const event of stream) {
  if (
    (event.type === 'agent.tool_use' || event.type === 'agent.mcp_tool_use' || event.type === 'agent.custom_tool_use') &&
    event.evaluated_permission === 'ask'
  ) {
    await client.beta.sessions.events.send(session.id, {
      events: [{
        type: 'user.tool_confirmation',
        tool_use_id: event.id,
        result: (await approve(event)) ? 'allow' : 'deny',
      }],
    })
  }
}
```

The `approve()` function is the developer's own code. It can ask a person or apply a rule of the developer's making, and it should deny when unattended, which settles the overnight case.